# Decision Guide: Diagnosing Problems in Claude Code

Match the symptom to the behavior that Claude Code releases 2.1.101, 2.1.105 and 2.1.108 introduced.

**Is a response stuck with nothing arriving?** From 2.1.105, a stalled API stream aborts after 5 minutes without data, and Claude Code retries non-streaming. Before that change, the stream could hang indefinitely.

**Did a limit or server error appear?** Read the wording. Error messages in 2.1.108 tell server rate limits apart from plan usage limits. For 5xx/529 errors, follow the displayed link to status.claude.com.

**Was a slash command not recognized?** Check the closest match that 2.1.108 suggests for unknown slash commands. Names such as `/proactive` are valid on newer versions, since 2.1.105 made it an alias for `/loop`.

**Is a past session missing from `/resume`?** The picker in 2.1.108 shows only the current directory's sessions by default, and `Ctrl+A` widens the list to all projects.

**Did a fetched web page yield little real text?** CSS-heavy pages used to exhaust the content budget before the actual text was reached. The `WebFetch` tool in 2.1.105 strips the contents of `<style>` and `<script>` from fetched pages to prevent this.

**Is there an enterprise TLS proxy in the path?** It should need no extra setup from 2.1.101 onward, because Claude Code trusts the OS CA (certificate authority) store by default. Check whether `CLAUDE_CODE_CERT_STORE=bundled` is set, as that value limits trust to bundled CAs.

**Is the cause still unclear?** Run `/doctor`. Its 2.1.105 layout uses status icons, and pressing `f` has Claude fix the issues it reports.